**Q: I assumed the Zoom Plugin for Claude only handles video meetings. Our project is a contact center workflow, so is it useless to us?**

It covers more than meetings. According to its `AGENTS.md`, the Zoom Plugin in the anthropics/knowledge-work-plugins repository (directory partner-built/zoom-plugin) helps build focused Zoom implementations for six kinds of workflow: meetings, bots, chat, phone, contact center and virtual agent. Contact center is named explicitly, so your project falls within the stated scope, as would a chat or phone integration. The plugin also carries deep product-specific reference material under `skills/`, and its default routing entry point, `skills/start/SKILL.md`, is a reasonable place to describe your idea first.